# Code execution as the common cause of several ineligible Claude API features

Anthropic rates each Claude Messages API feature against zero data retention (ZDR, covering both Legacy ZDR and the beta Enterprise Frontier Safeguards ZDR, or EFS ZDR) and against HIPAA readiness. Seven platform entries fail both tests: Agent Skills, batch processing, the Files API, the MCP connector, MCP tunnels, programmatic tool calling, and dynamic filtering for web search and web fetch. The last two share one dependency, which is code execution.

**Programmatic tool calling** uses `/v1/messages` with the `code_execution` tool. It is built on code execution containers, whose data is retained up to 30 days, so neither arrangement covers it.

**Dynamic filtering** relies on code execution too. It is harder to notice, because `web_search_20260209`, `web_fetch_20260209` and later versions of each tool use it by default. One field on the tool turns it off:

```json
"allowed_callers": ["direct"]
```

The field has a different payoff for each tool. Web search regains eligibility for Legacy ZDR, EFS ZDR and HIPAA readiness. Web fetch regains ZDR eligibility only, since no version of `web_fetch` is HIPAA eligible. A further limit applies to fetching: website publishers might retain request data, such as fetched URLs and request metadata, under their own policies, even when the call is made under ZDR.

A successful response says nothing about coverage, because the API cannot be relied on to block an ineligible feature. Under either form of ZDR, data that such a feature handles falls outside the arrangement and follows the feature's documented retention policy. These ratings describe the Messages API, and the EFS ZDR ratings cover `api.anthropic.com` only.